After a shared HTTP client was rewritten at a stock-photo captioning firm, two calls broke in different ways. Looking up whether a customer is connected returns `400`, and disconnecting that same customer returns `404`, although the profile is visible in the Claude Console.

One dropped header can explain both. In Linked billing, part of the Claude Platform OAuth Beta Service, a missing beta header makes the status check (`GET /v1/user_profiles/{id}`) answer `400` and the unlink endpoint (`POST /v1/user_profiles/{id}/unlink`) answer `404`. The unlink call should look like this:

```bash
curl https://api.anthropic.com/v1/user_profiles/uprof_01HV9Z/unlink \
  -H "authorization: Bearer $ANTHROPIC_AUTH_TOKEN" \
  -H "anthropic-version: 2026-10-21" \
  -H "anthropic-beta: user-profiles-search-2026-08-30" \
  -H "content-type: application/json" \
  -d '{"oauth_app_id": "clid_01ABcDeFgHiJkLmNoPqRsTuV"}'
```

`ANTHROPIC_AUTH_TOKEN` holds the operator service account's access token. If the header is present and a `404` persists, verify the `uprof_…` ID, because both calls return `404` for a user profile that doesn't exist.